A film studio's social media intern, Aisha, is drafting a prompt that wraps each tweet in `input_tweet` tags and asks Claude to answer "Positive" or "Negative". Scrolling through reactions, she stops at one: "Yeah, sure, that was the best movie I've seen since 'Plan 9 from Outer Space'". She wonders which label a bare prompt would produce.

That tweet illustrates sarcasm, a corner case in sentiment classification. On the surface it appears positive because it says "best movie". It is actually sarcastic and negative, since Plan 9 is famously one of the worst movies ever made.

The fix is to add examples to the prompt, meaning sample input/output pairs that show Claude how to handle tricky cases. Aisha includes a sarcastic tweet labelled "Negative" beside a clearly positive one, plus context explaining why sarcasm should be treated carefully.